**Q: Code review question. A teammate's recovery path for `invalid_grant` on a Sign in with Claude refresh sends people to sign in again. What should I check in it?**

Check two things. First, the new sign-in should include offline access, the approval that lets your app keep its access. A sign-in without offline access makes no sign-in connection, which is the lasting link that lets your app get new ID tokens without another sign-in. Second, look at who triggers the flow. A sign-in with offline access ends the user's tokens on other devices, so if your app stores tokens on each device, the user should be the one to start it. Sign in with Claude is in beta, and its behavior can change.